Once Claude is live in Slack, an admin adjusts two kinds of things: settings that apply to the whole organization and the resources Claude can reach. For Claude Tag (Team and Enterprise plans), reachable resources are spread across five tabs named **Bundles**, **Claude's connectors**, **Personal connectors**, **Skills and plugins**, and **Channels**, all grouped under **Claude's access**. Above that group are organization-wide settings, among them **Model**, **Direct messages**, and **Enable Claude Tag in Slack**. All of it is on one page, `claude.ai/admin-settings/claude-tag`.